Autosheet is a plugin listed in the Claude marketplace under the description "Agent for Google Sheets work". It lets Claude run a specialized spreadsheet agent directly in Google Sheets. The user describes a task in plain language and supplies the address of a spreadsheet, and the agent that Autosheet launches carries out the work on that spreadsheet and reports back.